Farm managers ask a crop-monitoring assistant for satellite analyses that run in the background. In the logs, the developer sees `claude-opus-5-6` request a pause of 120 seconds, yet nothing fires when two minutes are up.

With async tools on the Claude Messages API, no server-side timer exists. `timeout_seconds` is an optional input that Claude puts on a `wait` call to limit that one wait, and the API takes no action on it. Nor does the API enforce `max_wait_seconds`, the optional limit in the wait tool's definition:

```json
{ "type": "wait_20261101", "name": "wait", "max_wait_seconds": 600 }
```

The application runs the clock, using the smaller of the two values. Here, `timeout_seconds` of 120 against `max_wait_seconds` of 600 gives a 120-second limit on leaving the `wait` call unanswered. When neither value is set, there is no limit at all, so the developer should consider adding one in the application's code.